# Accepted versus verified: two separate tests after compaction

Preserved thinking on the Claude API ties each `thinking` block to its context. The block's `signature` records the producing model and the conversation before it, and the API checks both on replay. On-demand compaction (beta `compact-2026-09-04`) replaces early messages with a signed `compaction` block, which raises two different questions.

The first is whether the API accepts the block. That test is loose: any model that supports the beta takes the block, whatever `system` or `tools` later requests use.

The second is whether the thinking in the kept turns, the messages left after the block, still verifies. Turns appended since the compaction request was sent stay in the history with their thinking, and that thinking keeps verifying under three conditions:

- The current model can read that thinking.
- Each compaction request made since the thinking was produced ran on a model with preserved thinking.
- `system` and `tools` still equal what the compaction request had. A `defer_loading: true` tool that nothing has referenced is the exception.

The summarized messages also matter, even though nothing before the block is sent any more. The kept turns are checked against those messages in the state they had when the compaction request went out, so an edit made in between is not allowed.

It follows that a new `system` or `tools` value after compaction has one possible consequence: the kept turns' thinking can become invalid. To avoid that loss, compact the entire conversation so that no turns are kept, then make the change on the next request.